The Claude 4 Invite Contest awarded four months of the Max plan for the Claude apps, and the reward ended when that period expired. At that point each winner was put back into the original subscription or plan held before winning. A winner who had started on the Free plan returned to Free, and one who had started on Pro returned to Pro.